**Can't I just tell Claude to "flag stale work" in the daily digest? Why bother with an exact number of days?**

A number takes the judgment call out of it. "Stale" depends on someone's sense of how long is too long, while "hasn't been touched in three days" is a fixed threshold, so stalled work surfaces itself. For a scheduled Claude Tag digest in a Slack project channel, put the number in the prompt:

```text
@Claude every weekday at 5pm, post a project digest: what moved today, what's blocked, and what hasn't been touched in three days.
```

With that wording, the third section of each weekday digest is defined by the three-day cutoff and not by an opinion about what counts as stale.